What shape should a ski resort's lift-maintenance guidance take before an agent can use it? The developer has one main write-up, two reference tables, and a CI job that can either produce an archive or send files one by one.

Claude Managed Agents (beta) takes this material as a custom skill, meaning a skill authored by the customer and uploaded to the workspace. The bundle is a directory with a `SKILL.md` file in it, plus whatever supporting files belong with it, so the write-up becomes `SKILL.md` and the tables sit alongside. Either CI option is acceptable: the directory can go up as a zip archive or as individual files.

The destination matters too. Skill bundles are sent directly to the Skills API with Create Skill, and they do not pass through the Files API. Amazon Bedrock is the exception to this flow, because agents there read skills from folders without the Skills API.